**If I change who's allowed to message my bot in the Claude Code Discord plugin, it applies right away without restarting anything, right?**

Yes, in the normal mode. The plugin keeps all of its access state in one file:

```
~/.claude/channels/discord/access.json
```

The `/discord:access` skill commands edit that file, and the plugin's MCP server reads it again each time an inbound message arrives. A new allowlist entry or policy change therefore takes effect with no restart. The exception is static mode: when `DISCORD_ACCESS_MODE=static` is set, the config stays pinned to whatever was on disk at boot.